**Logging why a refusal was never handed over**

An engineer who records refusals from the Claude API might want each log line to show whether lack of capacity prevented the retry. With server-side fallback (beta), one field answers that. If the next model was overloaded or rate limited, its name appears in `stop_details.recommended_model`. A `null` there points instead to one of five other listed causes: a declined compaction summary, an open tool-use block during streaming, no default model for the refusal's category, an excluded category, or a workspace rate limit set to 0.